**Data that changed between two calls**

A reconciliation script fetches a project report from the Usage and Cost Analytics API and then fetches the total, and the underlying data gets refreshed in between. The two results may no longer agree, and the remedy is to repeat both requests. Mismatched timestamps reveal this case: each response includes `data_refreshed_at` alongside `data`. Expect `dataRefreshedAt` in the Java and PHP SDKs, and `DataRefreshedAt` beside `Data` in the C# and Go SDKs. Reports by project and project tag are a beta feature under the header `analytics-usage-cost-2026-08-24`.